**Our team is sketching out a Claude Managed Agents project, and the agent will need a few secrets. Is there somewhere on the platform to keep them, or is that all on us?**

Claude Managed Agents has a resource for this called a vault. A vault stores credentials that Anthropic manages on your behalf, and it holds two kinds. The first is MCP credentials, which can be OAuth with auto-refresh or static bearer tokens. The second is `environment_variable` credentials, which get substituted into outbound requests at egress. Each secret inside the vault is an individual credential, and a session is given the vault through `vault_ids`. Vaults are part of the Managed Agents beta, so raw HTTP requests need the `anthropic-beta: managed-agents-2026-04-01` header.